The version requirements of the Anthropic TypeScript SDK cover the language and the runtime. TypeScript is supported at >= 5.0. Node.js is supported at 20 LTS or later, limited to non-EOL versions, meaning releases that have not reached end of life. Deno needs v1.28.0 or higher, and Bun needs 1.0 or later. The SDK provides access to the Claude API from TypeScript or JavaScript and is added with one command:

```bash
npm install @anthropic-ai/sdk
```